**The recorded `issuer` in an MCP client**

The recorded `issuer` is the value that a Model Context Protocol (MCP) client saves so it can later check which authorization server answered. Under the MCP authorization specification, version 2026-07-28, the client MUST take it from the selected authorization server's validated metadata document before redirecting the user-agent (the browser). It belongs in the same per-request record that holds the PKCE code verifier, along with the `state` value if one is used. The later check of the response's `iss` parameter relies on this value being authentic. An expected issuer obtained from unvalidated input gives no protection.